**The `bash` tool in the agent toolset (Anthropic Python SDK)**

`bash`, one of the tools returned by `beta_agent_toolset_20260401(env)`, runs unrestricted commands on the host. A self-hosted worker for a managed agent should therefore run inside a container or another isolation boundary that you control. The toolset's file tools behave differently, since they are confined to the workdir. `bash` does not inherit the runner's `ANTHROPIC_*` environment variables. To set the environment it sees, pass `AgentToolContext(env=...)`, using the class from `anthropic.lib.tools.agent_toolset`.